**Q: Sample server listens on 9000. Does Claude need `:9000` in the URL when going through the MCP tunnel?**

No. In the quickstart for MCP tunnels (research preview on Claude Platform), Claude calls the server at `https://echo.<your-tunnel-domain>/mcp`. Port 9000 appears in the proxy config, `config/mcp-proxy.yaml`, under `routes`:

```yaml
routes:
  echo: http://hello-mcp:9000
```

The value names the sample server's Docker Compose service, `hello-mcp`, and its port. The key, `echo`, matches the first label of the hostname that Claude uses. With a tunnel domain such as `abcd1234.tunnel.anthropic.com`, the address would be `https://echo.abcd1234.tunnel.anthropic.com/mcp`, and nothing listens on a public port.